**Skills in practice: three HubSpot examples**

HubSpot teams using Claude Cowork, the Anthropic product that lets Claude complete tasks autonomously with access to local files, rely on skills to handle repeatable work in a consistent way. Three leaders interviewed by Anthropic showed what a skill can encode.

A skill can hold a team's document conventions. Jon Blackwell, Manager of Business Systems, recalled that writing a Business Requirements Document (BRD) was once the part of each project nobody looked forward to. Handwritten notes had to be reviewed, versions compared across the team, and reviews coordinated, which cost days or weeks before the real work started. Blackwell's team then used Cowork to develop custom document-formatting skills fitted to how it works. A first draft now exists by the time of the kickoff meeting, and it keeps evolving as transcripts and new inputs are added to the session.

A skill can also carry one person's judgment. Daniel Jacobson, Director of Product Management for Developer Products, got generic output the first time Claude wrote a memo on request. By the hundredth, a memo-writer skill holding Jacobson's voice and decision frameworks brought the draft to 70% there. That experience underlies Jacobson's first piece of advice to new teams: "build skills, not prompts," because skills compound and prompts do not.

Finally, a skill can run a daily routine. Sejal Parikh, Staff Product Manager, named a daily reflection as the skill Parikh would never give up. It draws on Gmail, Calendar, Fellow, Slack, Google Docs and Linear, then returns a short end-of-day recap with top follow-ups already drafted in Parikh's voice. A separate writing style guide skill keeps every draft sounding like Parikh, whose context is stored in an Obsidian vault so that nothing is lost when moving between Claude Code and Cowork.